**Glossary: four tool-related terms from Claude Platform releases, July to September 2025**

**Citable documents in client-side tool results.** A client-side tool runs in the developer's application, which sends the result back to Claude. The Claude Platform launched support for citable documents in those results on September 3, 2025. The feature fit cases where the application had obtained a document itself and wanted Claude to be able to cite it.

**Code execution tool, v2.** The second version launched in beta on September 2, 2025 and replaced the original tool, which was limited to Python. It brought Bash command execution and direct file manipulation, including the ability to write code in other languages. A description of code execution as Python-only refers to the original tool.

**`text_editor_20250728`.** Anthropic released this updated text editor tool on July 28, 2025. It fixed some issues from the previous versions and added `max_characters`, an optional parameter controlling the truncation length, meaning how much of a large file is shown before the view is cut off.

**Web fetch tool.** Launched in beta on September 10, 2025, it allowed Claude to retrieve the full content of specified webpages and PDF documents. The retrieval was of named targets, such as a particular article or report.

Matching a task to a term works as follows:

- Reading a PDF report at a known address called for the web fetch tool.
- Running a shell command and writing out a file called for v2 of the code execution tool.
- Limiting how much of a huge log file came back from a view called for `max_characters` on `text_editor_20250728`.
- Citing a document that the application's own tool returned called for citable documents in client-side tool results.